**Playwright for Claude: Browser Automation Through the Accessibility Tree**

Playwright is a plugin listed in the Claude marketplace at claude.com/marketplace/plugins/playwright. It comes from Microsoft and takes the form of an MCP server, which in this case is the component that supplies Claude with browser tools. Its two purposes are browser automation and end-to-end testing. With it, Claude can interact with web pages, take screenshots, fill forms, click elements and run automated browser testing workflows. The marketplace listing showed 319,887 installs.

The design choice that defines Playwright MCP concerns how Claude perceives a page. The server automates interactions through structured accessibility data rather than screenshots. That data is the page's accessibility tree, and Claude works with it directly. The plugin's listing credits this approach with two results: automation that is fast and lightweight and needs no vision models, and interactions that are deterministic and reliable.

Screenshots still have a place in the plugin. They are not the basis on which Claude interacts with a page, but taking one is among the key capabilities. The others that the listing names are navigating to URLs, clicking elements, filling forms, handling file uploads, managing browser dialogs, generating PDFs and running custom Playwright scripts. Screenshots and PDFs are things the plugin can produce, while the accessibility tree is what Claude works from when it acts on the page.